A Go developer wants every empty interface in his service replaced with a concrete type, and he wonders how Claude should phrase the search given the braces. Claude Code's Grep tool, which searches file contents, runs on ripgrep and follows ripgrep's regex syntax. Regex metacharacters must be escaped, so matching the literal text `interface{}` takes this pattern:

```text
interface\{\}
```

If Claude sends something ripgrep won't accept, whether a pattern, a glob, or a file type, the call returns an error containing ripgrep's own diagnostic. Claude reads that message, fixes the input, and runs the search again. On macOS, Linux, and WSL, Grep is absent by default, and naming it in `--allowedTools` at startup is one way to get it.